New objects keep arriving under `slab/` and `media/` in a bucket owned by a wedding-planning app that uses Claude. The developer building a storage-growth chart wants to label which Anthropic role produces them and which role fetches them later.

Those prefixes hold Sealed Safety Data, which Enterprise Frontier Safeguards (EFS, in beta) keeps in the customer's own Amazon S3 bucket when customer-owned storage is set up. Two IAM roles handle the basic flow. Anthropic writes the data under `slab/` and `media/` through the role whose name ends in `ingest`. A different role, ending in `read`, reads under `slab/`, `media/` and `slab-manifest/` and lists those three prefixes.

For the chart, incoming data is labeled `ingest` and retrieval is labeled `read`. The `maintenance` role can also read and write objects under `slab/`, `media/` and `slab-manifest/`.